The feature-risk-assessment skill in Anthropic's Product Counsel plugin (`product-legal`, in the `claude-for-legal` repository) names in its description the situations that should call it up. Three are phrases a user might say: "deep dive on this risk", "risk assessment for [feature]", and "what could go wrong with". The fourth comes from another skill in the same plugin: when launch-review flags a novel issue, feature-risk-assessment is the intended next step.